# How to count tokens for Claude on Google Cloud (Google managed) with curl

The Token Count API, part of Claude's beta Messages API, measures how many tokens a Message contains, including tools, images and documents, without creating that Message. These steps make the call against the Google managed offering of Claude on Google Cloud, using curl and the model `claude-opus-5-5`.

**1. Set the project.** Put your Google Cloud project ID in the environment variable `ANTHROPIC_VERTEX_PROJECT_ID`. The shell expands it into the URL right after `/v1/projects/`. The location segment that follows is `global`.

**2. Have the gcloud CLI ready.** Authentication uses a bearer token from application default credentials. The command `gcloud auth application-default print-access-token` prints that token, and the request embeds it in the `Authorization` header. Keep that header in double quotes so that the shell runs the `$(...)` substitution.

**3. Use the Google managed address.** The host is `aiplatform.googleapis.com` and the path ends in `publishers/anthropic/models/count-tokens:rawPredict`. The familiar `/v1/messages/count_tokens` path is not part of this URL.

**4. Send the request.** A minimal call carries the API version, the model and one user message:

```bash
curl https://aiplatform.googleapis.com/v1/projects/$ANTHROPIC_VERTEX_PROJECT_ID/locations/global/publishers/anthropic/models/count-tokens:rawPredict \
    -H 'Content-Type: application/json' \
    -H "Authorization: Bearer $(gcloud auth application-default print-access-token)" \
    -d '{"anthropic_version": "2026-10-21", "model": "claude-opus-5-5", "messages": [{"content": "Hello, world", "role": "user"}]}'
```

**5. Read the count.** A successful Token Count API response reports the result in the `input_tokens` field.